**We run Claude on three clouds and ship one app built on it. How much of that does the vendor-link application want to know about?**

All of it. When you apply to Anthropic from a vendor's link for zero data retention or Enterprise Frontier Safeguards (in beta), your cloud admins gather the IDs of your other Claude organizations and of the AWS accounts, Google Cloud projects, and Azure subscriptions that use Claude. For Google Cloud, supply project numbers.

Your Product team covers the app. It says whether people outside your company use a product that you built on Claude and whether those people can prompt the model. It also provides a link to the product and a short description.